**The bash tool's version string is `bash_20250124`, which looks old to me. I assume the newer 5-series Claude models don't take it?**

They do. `bash_20250124` is the current version of Claude's bash tool, the client tool for shell commands that your application runs, and its supported models include these, by family:

- Opus: `claude-opus-5`, `claude-opus-5-5`, `claude-opus-5-6`
- Sonnet: `claude-sonnet-5`, `claude-sonnet-5-5`, `claude-sonnet-5-6`
- Haiku: `claude-haiku-5-5`
- Fable: `claude-fable-5`, `claude-fable-5-1`, `claude-fable-5-2`
- Mythos: `claude-mythos-5`, `claude-mythos-5-1`, `claude-mythos-5-2`, `claude-mythos-preview`

That comes to fourteen model IDs, in addition to several Claude 4-generation models. Set any of them as `model` and include `{"type": "bash_20250124", "name": "bash"}` in `tools`.